**Which Agent SDK building block matches which capability**

For plain conversation with no tools, the Python Claude Agent SDK building blocks are `ClaudeSDKClient` and a `system_prompt`. Letting the agent call the developer's own functions takes the `@tool` decorator together with `create_sdk_mcp_server`. Delegating work to sub-agents, which are helper agents directed by the main one, relies on `AgentDefinition` and the `Task` tool. Anthropic's agent-sdk-workshop repository teaches these pairs in that order in its guided demo, as Stage 0 (basic chat), Stage 1 (tools) and Stage 2 (sub-agents).